**Who does what when a Claude request includes web search? Trying to sketch the sequence.**

For a Messages API call to a supporting model such as `claude-opus-5-6` with the `web_search` tool attached, the flow has three parts:

1. Claude reads the prompt and judges whether a search is called for.
2. The API carries out the search and passes the results to Claude. This exchange can recur several times within one request.
3. When its turn ends, Claude delivers a final response that cites the sources it used.

Your application's role is to include the tool in `tools` and read the response. The searching itself happens on the API side, so your code does not have to call a search engine and send the results back to Claude.